# How Claude Tag reaches BigQuery

Claude Tag can query an organization's BigQuery datasets through its BigQuery connector. In any channel where the connector is on, Claude can run read-only queries against the datasets it has been granted.

**Identity.** Claude connects with a credential of its own rather than borrowing a person's. That credential is a Google Cloud (GCP) service-account key, which an admin uploads when setting up the connector. A query that a member asks for in a channel therefore runs as the service account, not as that member.

**Transport.** The connector calls BigQuery's HTTP API. It is separate from the personal connectors that members have in claude.ai.

**Custody of the key.** The uploaded key is held by a component called Agent Proxy. Agent Proxy exchanges the service-account key for an access token and injects that token at the network boundary. Neither the model nor the sandbox is given the key, so Claude uses the credential without ever seeing it.

**Know-how.** Access to an API and knowledge of how to use it are different things. The connector supplies the access, and a plugin that covers BigQuery supplies the knowledge of how to form and run queries. An admin adds that plugin on the **Skills and plugins** tab of the Claude Tag admin settings. If the plugin is missing, Claude can still reach BigQuery's API, but it has to work out the shape of the requests on its own, which is why the connector and the plugin should be set up as a pair.